A newsroom has a dozen scripts calling the Claude API for headlines, tagging and translation. One model is being phased out, and a developer has been searching repositories for its name, unsure whether she has found every caller.

Claude Console offers a usage audit that answers this from actual traffic:

1. Go to the Usage page in Claude Console at `https://platform.claude.com/spending/api-usage`.
2. Click **Export**.
3. Review the downloaded CSV, which breaks usage down by API key and model.

Rows naming a deprecated model, one that still works but is no longer recommended, show which API keys are still sending requests to it. If she knows which script uses each key, she can trace the traffic to its owner. The export lets the newsroom prioritize updates to newer models before the retirement date, when requests to the old model begin to fail.